**Permission modes in Claude Code cloud sessions**

Cloud sessions in Claude Code support three permission modes, the settings that control whether Claude asks before editing files or running commands: Accept edits, Plan, and Auto. Bypass permissions, the mode that skips most prompts, is not offered in a cloud session. That exclusion also covers sessions that run in a self-hosted environment.